People, workflow and integrations are the last three groups that `/litigation-legal:customize` lists from the practice profile of the litigation-legal plugin, in Anthropic's claude-for-legal repository. People holds matter leads, the in-house team, outside counsel by matter type and the escalation chain. Workflow holds matter workspaces, the portfolio log, the outside counsel (OC) status cadence and the legal hold refresh cadence. Integrations records the status of document storage, e-filing, calendar and Slack, plus the fallbacks.